**A 1-hour cache for the main conversation, 5 minutes for subagents**

API-key users and cloud-provider users of Claude Code may want different prompt cache lifetimes for different parts of a session: one hour for the main conversation, five minutes for subagents. That split became possible with the 2.1.243 release on August 25, 2026. It brought two settings for the purpose, named `promptCacheTtl` and `subagentPromptCacheTtl`.